**Serialized tool input: parse it, never match on it**

Serialized tool input is the JSON text form of the arguments in a Claude tool call. Code that handles tools on the Claude API should never run raw string matching against that text. The rule exists because Claude model versions differ in Unicode and forward-slash escaping, so the characters can change while the meaning stays the same. The correct step is to parse the text and then inspect the resulting values, as in this Python function.

```python
import json

def is_report_request(serialized_input):
    args = json.loads(serialized_input)
    return args["folder"] == "reports/weekly"
```